# Decision guide: reading `evaluation` on a Managed Agents tool call

Tool use events in Claude Managed Agents (beta) can carry two related fields. `evaluated_permission` is the outcome (`allow`, `ask` or `deny`), and `evaluation` says which resolved `permission_policy` produced it. Start from `evaluation.type`.

| `evaluation.type` | Meaning |
|---|---|
| `always_allow` | Accompanies `evaluated_permission` `allow` |
| `always_ask` | Accompanies `evaluated_permission` `ask` |
| `auto` | The server judged this invocation individually |

If the type is `auto`, open the `evaluated_permission` object nested inside `evaluation` and read its own `type`:

- **`allow`**: the server considered the invocation safe to execute without client approval.
- **`ask`**: the server reached no judgement and holds the invocation for the client to approve. Its `reason_code` is currently "indeterminate".
- **`deny`**: the call is not executed, and an error tool result is appended in its place. A `reason_code` of "high_risk" means the invocation was judged high-risk. A `reason_code` of "indeterminate" means no judgement was reached and the call was not held for approval, for example because the organization is out of credits or has reached a spend limit.

Since "indeterminate" occurs under both `ask` and `deny`, check the nested `type` along with the code.

```json
{
  "type": "auto",
  "evaluated_permission": {"type": "ask", "reason_code": "indeterminate"}
}
```

Give any branch on `reason_code` a default case. The value is a string of up to 64 characters from an open registry, and clients must tolerate values beyond the current ones. On `ask` judgements the code serves client branching and audit rather than display to end users.

If an `agent.custom_tool_use` event has no `evaluation`, either `evaluated_permission` is absent too, or the server refused the call before any policy applied (for example, the tool was removed from the session). Such a refusal shows `deny`.